"It feels slow in the terminal but fine in the browser," a customer tells Anil, whose ticketing connector is published in the Claude connector directory as a remote MCP server. He would like numbers for each place people use Claude.

He can get them from the Usage by product table in the developer portal at claude.ai/directory/manage. The table splits traffic by the Claude product that sent the calls, such as claude.ai, Claude Desktop, Claude Code, and Cowork. Each row reports 7-day calls, error rate, and p50, p95, and p99 latency, so Anil can set the Claude Code row beside the claude.ai row.

Only a fixed set of Claude surfaces appears, and Anthropic's own internal monitoring traffic is left out. These metrics are in beta and can lag by up to 24 hours. Product rows with fewer than 50 calls are omitted.